The founder of a resume-formatting tool asks for evidence, from the AWS side, that Claude really uses the company's own KMS key. The developer considers building a homemade probe.

Two signals already exist for customer-managed encryption keys (CMEK) on Claude Platform. The first comes from the Claude Console: after you pick the key for a workspace, click **Save**, tick the documentation checkbox and click **Confirm**, the message **Workspace settings updated.** appears. The second comes from your cloud provider's audit log, which records Anthropic's calls to the key once the key takes effect.

Expect some noise in CloudTrail, as each check of the key in Claude adds four expected access-denied errors, which can be filtered out. The attachment itself is permanent, and deleting the key leaves Anthropic unable to recover the protected data.